**Why is Claude Code ignoring the `columns` value my mod passes?**

*I set `columns` in `$.ui.open`, and the sidebar pane still opens at some other width, even in a brand-new session. I assumed my value always wins. Is this a bug?*

It's expected behavior. `columns` is a request for the width of a pane beside the transcript, and the user's own choice overrides it. After the user has resized a pane in that position, panes open there at the width they picked. A resize from an earlier session counts too, which explains why starting fresh doesn't bring your number back.

The ceiling stays the same either way: the user's width, like `columns`, is limited to 45% of the terminal's width. If you're testing in the VS Code extension, note that it ignores `columns` altogether and sizes panes itself.